Upsert behavior on `POST /v1/organizations/spend_limits` means that one call either creates a member's spend limit override or replaces it. The key is the `(scope, period)` pair: `scope` identifies the user, and `period` is the recurring window over which the limit is enforced, with `monthly` the only supported value. If that user and period already have an override, it is overwritten in place and no second one is added. The endpoint belongs to the Spend Limits API for Claude Enterprise and needs an Enterprise Admin API key with `write:spend_limits`.